**Everything in our codebase goes through a wrapper that streams Claude's replies. Can the cache priming call use it as well?**

Not while the wrapper sets `stream: true`. A pre-warm request on the Claude Messages API uses `max_tokens: 0`: the API reads the prompt, writes the prompt cache at any `cache_control` breakpoint and returns without generating anything. Streaming implies output, and a budget of zero tokens cannot produce any, so the combination is rejected with an `invalid_request_error`.

Give the pre-warm a non-streaming code path. There is nothing to stream in any case, since the response comes back with an empty `content` array, `stop_reason: "max_tokens"` and a fully populated `usage` block.